Claude Tag needs three things in place before it triages a support team's escalations channel on its own. First, connect the team's ticketing tool. Second, give Claude Tag the triage job as a standing responsibility, meaning an ongoing job rather than a one-time request. Third, turn proactive replies on for the channel. With proactive replies on, Claude triages each escalation that is posted without anyone having to tag it.